**How to Test Your Way to the Right Claude Model**

These steps follow "Claude models explained: choosing the best model for your use case," an Anthropic article by Michael Segner dated July 24, 2026.

**Step 1: Learn the candidates.** The Claude model family is Anthropic's lineup of Fable, Opus, Sonnet and Haiku, and each weighs intelligence, speed and cost in its own way.

**Step 2: Pick a direction.** Anthropic's default is to start with the most intelligent generally available model, tune performance and cost with effort level, and test lower-tier models when latency- or cost-sensitive use cases come up. Some organizations go the other way, starting from the most cost-effective model and climbing classes until the quality bar is met. Both approaches appear in Anthropic's model selection documentation.

**Step 3: Read benchmarks for direction.** Benchmarks are pre-determined tasks or scenarios, often tied to one domain, whose solutions are known. They can help compare model classes and providers. With powerful models such as Opus and Fable they can reach saturation, meaning the model solves almost every question on the test.

**Step 4: Test on your own work.** Where benchmarks are saturated, Anthropic recommends real workloads or custom evaluations. A typical evaluation is a curated set of production problems, including difficult tasks where your current tools fall short, with success criteria defined by your team.

**Step 5: Settle the Opus-or-Fable question.** Both excel at coding, long-running agents and knowledge work. Anthropic's rule of thumb is that Fable is the answer when evals or internal testing show Opus struggling on some tasks. If Opus already clears the quality bar, its speed and price may make it the better choice. Anthropic adds that in real-world situations larger models such as Fable tend to have more wisdom, creativity and writing skill despite similar benchmark scores.